Every morning at six, someone at a ski-rental chain logs in and starts an agent by hand so that it can summarize yesterday's equipment returns. On the days that person oversleeps, no summary appears.

Claude Managed Agents can take the person out of the loop with a **scheduled deployment**. This object runs an agent on a recurring cron schedule, and each time the schedule fires it creates a session autonomously, with nobody present to start it. The feature is intended for work whose cadence is known ahead of time: nightly triage, weekly compliance scans and hourly monitors are typical cases, and a daily returns summary follows the same pattern.

Scheduled deployments are in beta and require the `managed-agents-2026-04-01` beta header. The SDK sets that header automatically for `client.beta.deployments.*` and `client.beta.deployment_runs.*` calls.